**We have to run Claude apps gateway on EC2-backed hosts using the instance's own credentials, and it can't load them. Is there a workaround that doesn't involve new roles?**

Yes: raise the instance metadata hop limit. With instance credentials, the gateway reads from EC2 instance metadata, and IMDSv2's default hop limit of 1 blocks that inside a container. Every Amazon Bedrock request then returns 502, with `Could not load credentials from any providers` in the log. Set the limit to 2 on the instance:

```bash
aws ec2 modify-instance-metadata-options --instance-id <id> --http-put-response-hop-limit 2
```

Use this only where instance credentials are unavoidable, because the change has tradeoffs. An ECS task role or EKS IRSA (an IAM role tied to the pod's service account) remains the preferred way to give Claude apps gateway on AWS its credentials.